# How to look up a chat file's name and creation time with the Claude Compliance API

These steps use curl and the Get file metadata endpoint, `GET /v1/compliance/apps/chats/files/{claude_file_id}`.

**1. Get the file ID.** The path parameter `claude_file_id` takes a tagged ID string such as `claude_file_abc123`. If the file came from a project, use the id of the `project_file` that the project's attachments endpoint returned, because this endpoint accepts those ids too. Store the value in the shell variable `CLAUDE_FILE_ID`.

**2. Prepare the headers.** The endpoint takes an `anthropic-version` header, which is a string. It also takes an `x-api-key` header, a string that is optional. The request below leaves `x-api-key` out and sends the key from `ANTHROPIC_COMPLIANCE_API_KEY` as a bearer token in the `Authorization` header.

**3. Send the request.**

```bash
curl https://api.anthropic.com/v1/compliance/apps/chats/files/$CLAUDE_FILE_ID \
    -H 'anthropic-version: 2026-10-21' \
    -H "Authorization: Bearer $ANTHROPIC_COMPLIANCE_API_KEY"
```

**4. Read the two fields.** A successful response includes, among others, entries like these:

```json
{
  "filename": "quarterly_report.pdf",
  "created_at": "2024-01-15T10:30:00Z"
}
```

`created_at` is the time at which the file was created, given as a string in date-time format. `filename` is the display name of the file.

**5. Allow for a missing name.** A file does not have to have a display name. When none is set, `filename` is null, so a script that prints names needs a fallback. The `id` field of the same response is a string that identifies the file and can stand in for the name.